**`unattended-upgrades` and your Claude Desktop offline repository**

`unattended-upgrades` shouldn't be given the apt repository in which you serve the offline Linux package of Claude Desktop on third-party (3P). When one download fails, `unattended-upgrades` skips Ubuntu's security updates too. To update the offline package on a schedule, run the update commands as root once a day from a systemd timer or your management agent.